**My subagent clearly has `web_fetch`, yet every single call dies with `url_not_allowed`. What did I break?**

Compare the subagent's `allowed_domains` with the coordinator's. In a Claude Managed Agents (beta) multiagent session, a roster agent's `web_search` and `web_fetch` calls must satisfy its own allow-list and also that of the coordinator, the agent that delegates to it, because allow-lists intersect. If the two lists have no domain in common, the intersection is empty. The tool is not removed in that case; it stays present, and each call fails with `url_not_allowed`, which matches your symptom. The fix is to keep every roster agent's allow-list inside the coordinator's: either add the subagent's domains to the coordinator's list, or restrict the subagent to domains that the coordinator already allows.